**How to handle `scan_unavailable` in the Plugins API**

A content scan in the Claude Platform Plugins API can end `errored` with the reason `scan_unavailable` (hyphenated for requests that send the `ce-plugins-2026-09-01` beta). The value has two possible meanings: this version's scan could not run, or scan results are unavailable at the moment. In the second case, every scanned version in the response shows `scan_unavailable`, including one whose scan is `completed`. Tell the two apart before uploading anything.

1. Wait a few minutes and read the version again. A changed result replaces the old one, so act on it.
2. If nothing changed, list the plugin's versions. Should this version show a different result in the list, act on that result.
3. Look at the other scanned versions in the same response. If one of them does not read `scan_unavailable`, this version's scan could not run, and it needs a new scan.
4. If no such version appears, results might still be unavailable. Hold the upload and return to step 1.

Give the loop a limit that you choose, such as 1 hour. At the limit, get a new scan if no version of the plugin has ever had a `pass` or `warn` scan. If one has, try again later.

**Getting the new scan**

No Plugins API request asks for a scan, and reads do not start one. Two routes exist for the same files:

* For an organization-owned plugin in a `manual` marketplace, upload them as a new version, which gets its own scan.
* Retry in claude.ai, if a retry is offered there. It scans the waiting version, or the served version (the one members receive) when nothing is waiting. Any other version, such as a release pipeline's new build, is out of its reach.

Contact support when neither route is available.